Yuki is writing a chat bot that posts a message when someone edits one of the team's OAuth apps. Logo tweaks should go to the design channel, and changes to permissions or return addresses should go to engineering. She needs the list of change labels to route on.

In the Claude Compliance API feed (`GET /v1/compliance/activities`), the `platform_oauth_app_updated` activity has an optional `updates` array. Each entry's `type` names the field that changed and takes one of 14 values:

```
apple_ios_attestation_environment
apple_ios_bundles
client_federation_rule_id
display_name
homepage_uri
logo_image_sha256
logo_uri
name
redirect_uris
scopes
status
unspecified
user_restrictions
verification_status
```

Yuki sends `logo_uri` and `logo_image_sha256` to design, and `scopes` and `redirect_uris` to engineering. She treats `name` and `display_name` as separate values and gives `unspecified` a fallback route.